`model.differential_expression` is the totalVI method that the scvi-tools skill in Anthropic's Bio-Research plugin uses for RNA differential expression on CITE-seq data (RNA plus surface proteins). In the skill's totalVI reference, `groupby` names the cell grouping, here the `leiden` clusters produced earlier by `sc.tl.leiden`, while `group1` and `group2` give the two cluster labels as the strings `"0"` and `"1"`. The result is kept in `de_rna`.

```python
de_rna = model.differential_expression(
    groupby="leiden",
    group1="0",
    group2="1"
)
```